**Workspace activity types in the Claude compliance feed**

`GET /v1/compliance/activities`, the Claude Compliance API's activity feed, includes these workspace activity types:

- `platform_workspace_created`: a workspace was created.
- `platform_workspace_archived`: a workspace was archived.
- `platform_workspace_anthropic_human_review_updated`: the workspace's Anthropic human review setting was enabled or disabled.
- `platform_workspace_inference_data_retention_disabled`: the zero data retention override was disabled for the workspace.

Each is a valid value for the `activity_types[]` query parameter.